**Q: My plan is to show leadership how many lines Claude Code helped us write. More lines means more productivity, so that's a solid measure, isn't it?**

No. The Claude Code ROI guide in the anthropics/claude-code-monitoring-guide repository rates that metric low reliability. Claude Code does report it: the telemetry metric `claude_code.lines_of_code.count` measures code additions and modifications. The guide warns, however, that lines of code can be misleading, and its example is refactoring, which may reduce lines of code while improving quality. Of the guide's core productivity metrics, `claude_code.pull_request.count`, which counts PRs created during Claude sessions, gets the high reliability rating.